A Team or Enterprise member without billing access who wants to ask an admin for usage credits has to do it from Claude Code's interactive CLI. The request depends on a confirmation step shown nowhere else. Trying from a phone or browser over Remote Control sends nothing to the admin: `/usage-credits` instead replies with a pointer to run the command in the CLI.